A Claude Code session can be saved on an SSH host and still be absent when a Claude Desktop user looks for it. One reply from a provider other than Amazon Bedrock is enough to exclude it, and so is having been opened under a Claude sign-in at any time. The rule behind both cases is that `/resume` for host-saved sessions accepts only sessions that ran entirely on Amazon Bedrock.